How does a script know it has seen every workspace an automation identity belongs to? Elena, a data engineer, had been guessing by counting rows and stopping when a batch looked short.

The response itself gives the signal. The Claude API's List Workspaces For Service Account endpoint, `GET /v1/organizations/service_accounts/{service_account_id}/workspaces`, returns two top-level fields. `data` is an array of `ServiceAccountWorkspaceMember` objects, which describe the service account's memberships. `next_page` is either a string or null: an opaque cursor for the next page, or null if there are no more results.

Elena's loop therefore collects the objects in `data` and then checks `next_page`. A string means she repeats the request with that value in the `page` query parameter, and null means she stops. Each request carries an OAuth access token with the `org:admin` scope, as Admin API keys are not accepted.